**Can I refer to a file by its name, like `report.pdf`, when deleting or downloading from Claude's Files API? TypeScript beginner.**

The single-file methods take the file's ID, a string that looks like `file_011CNha8iCJcU1wXNR6q4V8w`. You pass it directly as the argument to `client.files.retrieveMetadata`, `client.files.delete` or `client.files.download`. If you only know the name, `client.files.list()` can find the ID, since each listed file exposes it as `f.id`:

```typescript
import Anthropic from "@anthropic-ai/sdk";

const client = new Anthropic();

for await (const f of client.files.list()) {
  if (f.filename === "report.pdf") console.log(f.id);
}

await client.files.delete("file_011CNha8iCJcU1wXNR6q4V8w");
```

Replace the sample ID with the one you find. These methods need `@anthropic-ai/sdk` 0.119.0 or later and no beta header.